**Writing upgrade guidelines for new hires. In a few sentences, how do major and minor releases of the Anthropic Python SDK differ in what they can change?**

A new major version is what brings a new Claude API version. Each major version of `anthropic` uses the API version that was current when it was released; 2.0.0, for instance, is the first to use `2026-10-21`. A minor version keeps you within the same major, so it isn't the route to a new API version. It can still contain backward-incompatible changes, though, because the package only generally follows SemVer (semantic versioning). Those changes come in three kinds: ones that affect only static types without breaking runtime behavior, ones to technically public internals not intended or documented for external use, and ones not expected to impact the vast majority of users in practice.